Taking a Slack channel out of Claude Tag and later setting it up again gives it a new ID, so this Python SDK call with the earlier ID gets `404`:

```python
client = anthropic.Anthropic()

channel = client.beta.organization.claude_tag.slack_channels.retrieve(
    "slch_011CZkZmRt4vNq8sHbYw2KdX"
)
```

The same holds for a workspace's `slws_` ID. In the Claude Tag API, a beta for Claude Enterprise organizations only, this event is called removal. The single other cause is someone setting a channel up again in claude.ai with read-only mode off, which can replace its record and is called replacement.